An incident thread that runs from alert to resolution, invented as test data, sits among the fixtures of the anthropics/oncall-kit GitHub repository. In the fictional story, dated 2026-05-24, an alert fires at 11:17. The responding engineer notes that she looked at error rate by release tag, diffed the release against the previous one and checked canary results in the pipeline. After naming the cause and the fix, she closes with a message stamped +21m: "metrics back to baseline. resolving." The thread describes no real incident, and its path is `test-fixtures/corpus/threads/INC-2036.md`.